**Adaptive thinking**

Adaptive thinking is the Claude Messages API mode that hands Claude two decisions: whether to think, and how much. A request turns it on like this:

```json
"thinking": {"type": "adaptive"}
```

Of the 20 Claude models that support thinking, two answer this value with a 400 error: Claude Opus 4.5 and Claude Haiku 4.5. Where a model already thinks by default, as Claude Sonnet 5.6 and Claude Mythos 5.1 do, the explicit value and an omitted field are equivalent in behavior and in caching.